**Q: A colleague told me that the AI Lawyer plugin for Claude comes with five skills. Did she count correctly, and what are they called?**

She counted correctly. The Claude marketplace listing for AI Lawyer shows five skills, each with a description of its task and of when to use it:

- case-organization arranges work in AI Lawyer into cases.
- contract-review reviews a contract or other legal document kept in AI Lawyer.
- document-drafting drafts, revises and exports an agreement.
- get-started helps set up and try AI Lawyer after connecting it.
- legal-research researches a legal question and reports the answer with its sources and its limits.

Alongside these five skills, the plugin includes a connector named AI Lawyer, which connects to mcp.ailawyer.pro.